# Decision guide: which message call to use in v1 of the Anthropic Python SDK

Several call patterns from the `0.x` releases are gone in v1. Find your situation to pick the replacement.

**Your code calls `client.completions.create()`.** The legacy Text Completions API has been removed, together with the `HUMAN_PROMPT` and `AI_PROMPT` constants, which have no replacement. Rewrite the call with `client.messages.create()`.

**You describe structured output with a schema dict.** A dict is no longer passed as `output_format={...}` on any message method or helper. Put it under `output_config`:

```python
client.messages.create(..., output_config={"format": {...}})
```

**You describe structured output with a class.** The helpers keep `output_format=Model`, so a class such as `Order` is passed as before.

**You want parsed output without streaming.** Use `messages.parse()` or `beta.messages.parse()`. The `parse()` helper always makes a non-streaming request.

**You want parsed output and streamed events.** The `stream` argument of `parse()` never worked and no longer exists. Call `messages.stream(...)`, which supports the same structured output types:

```python
with client.messages.stream(..., output_format=Order) as stream:
    for event in stream:
        ...
    order = stream.get_final_message().parsed_output
```

**You need to test what kind of stream you hold.** The object from `client.messages.stream()` is a `MessageStream` (or `AsyncMessageStream`), and in v1 `isinstance(x, Stream)` returns `False` for it. Import `MessageStream` from `anthropic.lib.streaming` and test `isinstance(x, MessageStream)`. Testing against `Stream` remains right for a raw `create(stream=True)` stream.